A newsroom tool summarizes wire stories, with an output cap and a cost spreadsheet both tuned on Claude Sonnet 4.6. After switching to Claude Sonnet 5.6, summaries of the usual length run into the cap, and token totals exceed the forecast.

The tokenizer, which converts text into tokens, explains both. For the same text, Claude Sonnet 5.6 produces about 30 percent more tokens than Claude Sonnet 4.6, Claude Sonnet 4.5, Claude Sonnet 4 or Claude Haiku 4.5. The exact increase depends on the content.

The developer should revisit the output cap, which is `max_tokens` in the Messages API (`maxTokens` in the Java and PHP SDKs, `MaxTokens` in C# and Go). The cost estimates need redoing too. Compared with those three Sonnet models, the price per token is lower, so both the price and the count change in the calculation.